A product owner for a grocery delivery agent must approve a change she did not watch being made: the substitutions specialist became a tool that the main agent calls. She wants to know what evidence the report will put in front of her.

With Anthropic's single-agent-loop-kit, step 4 of the skill ends in a check-in that uses the layout in `SKILL.md`, with parts called Found, Recommend and Need. Found holds the evidence. It contains the comparison table between eval variants, every task that changed together with its cause from the trace, and anything that was skipped. It also lists any task whose route changed and what was edited in the main agent's prompt, which is the one part of the change that every task shares. She reads these findings and then makes the decision herself.